No special bookkeeping is needed to store a turn in which Claude called both an Anthropic-run server tool and one of your client tools. Record it as you would any Claude API tool-use exchange: the first response under the `assistant` role, your `tool_result` blocks under the `user` role, and the continuation as a second `assistant` entry. Later requests carry that whole sequence, in that order, in the `messages` array.